`contact_center_recording:write:admin` carries the description "Manage all contact center recording information" among Zoom's classic OAuth scopes. Every API associated with it is a deletion: Delete a recording, Delete engagement recordings, Delete queue recordings and Delete a user's recordings. No create, update or list API is attached to this Zoom Contact Center scope in `classic-scopes.md`, the scope reference that ships in the OAuth skill of the Zoom plugin in the anthropics/knowledge-work-plugins GitHub repository.